City-council transcripts run long, and a civic-journalism tool feeds Claude a year of them in one prompt, about 300k input tokens. The developer's cost estimator has a branch labeled "different math above 200k" and nobody knows what belongs in it for accelerated requests.

Fast mode on Claude Platform, turned on with `speed: "fast"`, is priced at a multiplier on the model's standard rates, and that pricing holds across the full context window, including requests over 200k input tokens. The estimator can use the model's fast mode rates for short and long prompts alike.

For Claude Opus 5.5 those rates are $8 USD per million input tokens and $40 USD per million output tokens. A 300k-token prompt with a 2,000-token summary costs $2.40 plus $0.08, before any prompt caching multipliers or data residency multiplier, which apply on top.